**Retired model plus custom `top_p`: what do I fix first?**

I'm moving an old service to the `anthropic` Python SDK 1.x. One call sets `top_p` and pins a model our platform has already retired. My plan was to shift `top_p` into `extra_body` and call it done.

**Answer:** Choose the replacement model first, because it decides whether the sampling setting survives. That goes for `temperature` and `top_k` too. On API version `2023-06-01`, a replacement like Claude Sonnet 4.6 accepts these parameters, so a setting you depend on can move into `extra_body`, which is merged into the request JSON. Claude Opus 4.7 and later Opus models return a 400 for any request carrying one, so with those you delete it.